The twenty ugliest outputs from a Claude-powered sports-recap writer seemed the obvious ones to study, so a developer made them the study set. Three rounds later those twenty score much better, while the remaining games have not moved.

That pattern, a healthy train gain with a flat test score, is the signature of a hand-picked train slice in eval hill-climbing. Train is the slice whose transcripts the analyzer reads to propose changes; test is the unread remainder. Selecting train for low scores does two kinds of damage. The analyzer sees only pathological cases and tunes for the tail. Those cases also regress toward the mean on a re-run anyway, so part of the gain appears without any fix. The sound method draws the split at random, stratified by `tags[0]`, never by baseline score, and gets enough failures by making train big enough.